**Old list version gone from the Console, and no Configure button either**

*Two oddities. I checked a customer against an EFS eligibility list a while back, and that version isn't a choice under **Eligibility list version**. A coworker also can't find **Configure** on the **Programs** page.*

These have separate fixes. For the first, start by matching the customer against the newest Enterprise Frontier Safeguards (EFS) eligibility list. The Claude Console has no download for that list, so get it with the API, or from your Anthropic account team if you can't use the API.

For the second, a missing **Configure** on the **Programs** page means you should check your organization's access to EFS.